**Q: Strategy and research: what can Claude pass to Revnu?**

Through the Revnu connector in the Claude marketplace, Claude can delegate both kinds of work to Revnu, an AI growth agent. On the strategy side, the connector's listing names growth and marketing strategy, positioning, messaging and pricing. For research, it names market and competitor research as well as researching potential customers. The listing says Revnu takes on such jobs with its own memory of the company and of what has worked before, does the work itself, and reports back in the conversation with Claude.